A log of Inference hooks verdicts has to answer two questions. The first is whether this delivery has been seen already; the second is which Activity Feed denial belongs to a given record. An AI security server built for a Claude Enterprise organization answers them with different identifiers. Duplicate detection and the record key rely on the per-delivery value in `webhook-id`, also present as `request_id`. The connection to an `inference_hooks_request_denied` activity relies on the `reference_id` that the server returned.